**Q: Our endpoint is stroke. How much do we need to say about what counts as one, going by the FDA protocol template in anthropics/healthcare?**

Enough to explain it fully. The clinical-trial-protocol skill's FDA clinical protocol template says in Section 8.1 (Efficacy Assessments) that any definitions used to characterize outcomes should be included and fully explained. Two of its three examples concern stroke: characterizing a stroke as thrombotic or hemorrhagic, and distinguishing a transient ischemic attack from a stroke. The third is the set of criteria for determining that an acute myocardial infarction has occurred. If your trial uses such definitions to characterize its outcome, they should be spelled out in 8.1.